**Decision Guide: Joining Two Zoom Meetings at Once**

This guide follows the multiple-meetings reference in the meeting-sdk skill of the Zoom plugin, a partner-built Claude plugin in anthropics/knowledge-work-plugins. Its starting point is that attending two Zoom meetings at once typically requires two separate Zoom Meeting SDK instances, and often separate process or browser contexts or separate devices.

**Step 1: Clarify the request.** The reference names three things to establish.

1. Find out the platform, which may be Web, Windows/macOS, Android/iOS or Linux.
2. Ask whether the person needs audio/video in both meetings concurrently, or only needs to monitor or view one meeting while connected to another.
3. Ask whether any compliance constraints apply, such as constraints on recording or transcription.

**Step 2: Consider the options.** The reference lists three approaches under the heading of what usually works.

| Option | Note in the reference |
|---|---|
| Two devices | This is the simplest option operationally. |
| Two separate processes | This option is for desktop apps. |
| Two separate browser profiles or containers | This option is for web, if the environment supports it. |

**Step 3: Match the platform to an option.** A desktop app points toward two separate processes. A web integration points toward two browser profiles or containers, but only when the environment supports that arrangement, so support has to be confirmed first. The two-device option is listed without any platform attached to it, and the reference describes it as the simplest to operate. All three options are presented as what usually works, which is not a guarantee for a given integration.